**The `sub` claim in sign-in with Claude**

`sub` is the ID token claim that identifies a person's Claude account within one OAuth app. In signing in with Claude, a beta service on Claude Platform, it is stable and pairwise, meaning that every app receives a different `sub` for the same account. That includes a developer's own other apps. Treat the value as an opaque, case-sensitive string of up to 255 ASCII characters, and don't parse it.